# Worked example: checking an onboarding flow with Claude Code Desktop

Priya is building an iPhone app on her Mac and wants Claude to test its onboarding screens. She uses the iOS Simulator pane, a public beta feature of Claude Code Desktop on macOS that streams Apple's iOS Simulator beside the conversation.

She opens the **Code** tab and starts a session with the app's project as the project folder. Any project that builds an app for the iOS Simulator qualifies. Her first message is framed around running the app:

```text
Build the app and run it in the simulator to check the onboarding flow.
```

Priya doesn't enter a command or change a setting to see the simulator. The pane opens by itself when the app starts. Because this is the first time Claude has used that simulated device, the desktop app might ask her to allow it. Claude then installs the app, taps through it, and reads the screen.

One screen needs a layout fix, and Claude edits it. Priya follows up by asking Claude to verify the change, which is the step to take after any bug fix or screen edit. Had she opened the session with a question about appearance, such as "does the new screen look right?", Claude would have started a simulator before beginning the work.

Last, she wants to see the flow on a particular model. The pane shows whichever device the app actually launched in, so she names one: "run it on the iPhone SE simulator". Claude targets that device when it builds and launches.